Consider a chat interface that prints Claude's reply as it arrives, where a safety classifier refuses the request partway through and a second model takes over. The interface can still show text live. It can also flag the handover point for the reader and identify the model responsible for the answer. On the Claude API, this is done by streaming a response with server-side fallback, which is in beta and is enabled per request by setting `fallbacks`.